Within a few days, and not on day 29, is when an organization should tell a requester that it needs proof of identity. The reply asks for a specific verification step and states that no personal data can be provided in response to an unverified request. Such a reply only arguably pauses the response clock, so delay is discouraged. Claude drafts this message under the `dsar-response` skill, which handles Data Subject Access Requests in the privacy-legal plugin of Anthropic's claude-for-legal repository.